**`BetaManagedAgentsAgentAutoEvaluatedPermission`**

`BetaManagedAgentsAgentAutoEvaluatedPermission`, in the beta Claude Managed Agents API, holds the judgement that the server makes for each invocation when the auto permission policy applies. It has Allow, Ask and Deny variants, and its type always equals the top-level `evaluated_permission` of the event. The union is open, which means that clients must tolerate variants they do not know.

```
BetaManagedAgentsAgentAutoEvaluatedPermission =
  BetaManagedAgentsAgentAutoEvaluatedPermissionAllow
  or BetaManagedAgentsAgentAutoEvaluatedPermissionAsk
  or BetaManagedAgentsAgentAutoEvaluatedPermissionDeny
```